**Q: Checklist, please: what order do I follow to ship connectors together with my sign-in-with-Claude OAuth app?**

For this beta feature, there are four steps:

1. Test each connector on its claude.ai test page.
2. Start publishing the app in the Claude Console. Before submitting, pick up to 10 connectors under **Include your connectors**, if the publish dialog box displays that option. Their servers must use this app's client ID. The Console submits them right after the app.
3. Once the app's status is **Active**, show the Claude sign-in button to everyone.
4. Look at each connector's status in the **Sign-up with Claude** column.

The last step matters because Anthropic can approve the app without approving a connector.